**Thinking disabled works on Claude Opus 5 sometimes and fails other times. Why?**

*Same `thinking` value, same model. The only thing that varies is effort.*

Effort is the cause. On Claude Opus 5, and likewise on Claude Haiku 5.5, the Messages API accepts `thinking.type` `"disabled"` only when effort is `low`, `medium` or `high`. Pair it with `xhigh` or `max` and you get a 400 error. This combination is valid:

```json
{
  "thinking": {"type": "disabled"},
  "output_config": {"effort": "high"}
}
```

Both models think adaptively when the `thinking` field is missing, meaning Claude determines whether and how much to think. At `xhigh` or `max`, let them do that. The value `"enabled"` (extended thinking with a token budget) is no workaround, as Claude Opus 5 and Claude Haiku 5.5 both reject it with a 400 error.